Someone with "Can edit" access to a Claude project can set its cost code, but that access alone doesn't let them define new tags or see spend by tag. In the project tags beta for Claude Enterprise plans, defining tags and their values belongs to the Primary Owner, Owners, and custom roles with Owner access. Spend by tag is visible to the Primary Owner, Owners, and custom roles holding Analytics view and Billing view access. Only the Primary Owner creates API keys.